**Q: If I make a typo in a Claude Code permission rule, does it tell me, or does the rule just silently fail?**

It tells you, and the warning depends on the kind of mistake. When a rule is malformed, meaning it doesn't properly follow the `Tool(content)` form, Claude Code skips it and warns:

```
Invalid permission rule "..." was skipped: Malformed Tool(content) rule
```

The quoted part identifies the rule, and a skipped rule isn't in effect until you correct it.

When the name you wrote matches no tool that Claude Code knows, the warning is `matches no tool · check for typos`, which can also appear as `matches no known tool — check for typos`. In that case, check the spelling of the tool name.